**I remember cache diagnostics being listed as plain "eligible" for both ZDR and HIPAA. Did I get that right?**

Not quite, on either count. For HIPAA, cache diagnostics is not eligible. For zero data retention (ZDR), its status is "Eligible (qualified)", and restrictions apply to Covered Models. These statuses cover requests to `/v1/messages` that include the `diagnostics` object, the Messages API option for explaining prompt cache misses. The data handling behind the ZDR entry works like this: your prompts and Claude's outputs are not stored, but a fingerprint of cryptographic hashes and token-count estimates is retained briefly so that your next request can be compared against it.